**Q: I've run plugin evals for a while and now want my scaffold script to do more setup, including writing project configuration for Claude. What limits should I know about?**

There are two. First, the scaffold script (the Bash script in `context.scaffold_script`, executed when you pass `--scaffold` to `claude plugin eval`) has to exit with status 0 within 120 seconds. A non-zero exit or a longer runtime gives that run a score of 0 and a `scaffold failed` error.

Second, the configuration part of your plan won't work. Claude Code doesn't load project configuration that the script writes during a plugin eval. Limit the script to creating files and setting up git state, and keep that work quick enough to fit the time limit.